Version B of a data-analysis assistant beat version A, and nobody can explain it. The Claude agent answers questions about sales spreadsheets, and the team's test harness prints one total per version. A second, more detailed test set also exists, which keeps each tool call and any helper query file the agent saved for later use.

Given that choice, the `/claude-api hillclimb` workflow, which iterates on a Claude app against a fixed eval, prefers the detailed set. An inspectable mechanism lets the developer see why a variant won: perhaps the trace of tool calls changed, or the agent wrote an artifact and reused it. A black-box score delta can't be attributed to anything, and it may not generalize.

Inspectability is one of three selection criteria, together with low run-to-run variance and a score that the tuned mechanism actually drives.